A podcast show-notes service sends few requests to the Claude Messages API, yet it keeps getting 429 errors. The developer counts calls per minute, sees a small number, and retries on a fixed one-second timer.

Request count is only one of three measures. Messages API rate limits are set per model class in requests per minute (RPM), input tokens per minute (ITPM), and output tokens per minute (OTPM). Going over any single one produces a 429, so a handful of very long transcripts can exhaust ITPM while RPM is barely touched.

Two changes fix the handling. First, read the error, because it describes which limit was exceeded. Second, replace the fixed timer: when the response includes a `retry-after` header, its value is the number of seconds to wait before sending the request again.